**How to get a floor layout saved in claude-for-manufacturing**

In Anthropic's claude-for-manufacturing plugin, a floor layout records where machines sit on a plant's floor plan so that production reports can draw their figures in place. The setup turn of the `daily-production-report` skill is the only run that writes it. All other runs read it and nothing more. These steps cover the conditions for a save.

1. **Get a usable read of the drawing.** The layout's `Read` header line grades the read as `clean`, `partial` or `poor`. A `poor` read is never saved.
2. **Confirm the matches.** The person reviews which shape on the drawing corresponds to which machine in the data. The setup turn does not write until this confirmation has happened.
3. **Check each row's marks.** A machine row's own `Read` value is `clear` or `unsure`, and its `Status` is `confirmed`, `proposed` or `unmapped`. A label marked `unsure` can never be `confirmed`, and figures are drawn only for `confirmed` rows. The `Confirmed at` column records the day the person said yes for those rows and shows `-` for the rest.
4. **Type a name or role.** It goes into `Confirmed by` together with the date. The value is never taken from the account, and with no value there is no save.

```
- **Confirmed by:** plant manager, 2026-11-10
```

5. **Expect the version to move.** `Layout version` is an integer that begins at 1 and rises by 1 with every save, and a layout with no version line counts as version 1. `Contract version` is a separate line set to 2; where it is absent, the layout is read as version 1 with the contract's missing-behavior defaults.